On-call engineers for an airline's baggage-claim chatbot want a terminal command that dumps every organization-wide Claude ceiling during an incident. A few lines against the Rate Limits API with the Python SDK will do it, given an Admin API key in `ANTHROPIC_API_KEY`:

```python
import anthropic

client = anthropic.Anthropic()

for entry in client.organization.rate_limits.list():
    models = f" ({', '.join(entry.models)})" if entry.models else ""
    print(f"{entry.group.type}{models}")
    for limit in entry.limits:
        print(f"  {limit.type}: {limit.value}")
```

Each entry is one rate limit group, and the outer loop pulls in more pages when there are any. The `if entry.models` test is there because `models` is `null` for groups other than `model_group`, such as `batch`. The output covers the Messages API and its supporting resources; limits for other products, such as Claude Managed Agents, are not included.